Every `thinking` block with text in a payroll reconciliation agent's output is assumed to be followed by a tool call. One night the parser crashes: a `claude-mythos-5-2` response ended on `model_context_window_exceeded`, and such a block was the very last item.

The agent uses progress updates, the notes Claude Mythos 5.2 writes as `thinking` blocks between tool calls, through `display: "updates"` and the `thinking-display-updates-2026-08-18` beta. A response on the Claude API can stop on `max_tokens`, `model_context_window_exceeded` or `stop_sequence` shortly after a tool call or result. Its final block can then be an update that stands in for the unfinished work, with nothing after it.

The parser has to allow for a trailing update after these three stop reasons. With Resumable Messages turned on, the response has no such block.